Looking at a list of his most expensive developer sessions, a CTO at a fintech startup is tempted to impose one low ceiling on everyone. Anthropic's article on Claude Code costs on Google Cloud argues for guiding developers rather than restricting them with arbitrary caps. Its reasoning is that high-cost Claude Code sessions are not necessarily bad and are often high value, since they generally come from power users who try new workflows and get a lot of work done. The article says waste tends to sit in the long middle of heavy spenders. It gives two examples: using Fable for a daily routine that Sonnet can easily handle, and a forgotten scheduled task that nobody cares about but that keeps running automatically. Those patterns are where the CTO can look for waste.